**Q: I always ramble at the top of my specs. What does write-spec expect the opening description of the problem to contain, and how long should it be?**

Keep it to 2-3 sentences describing the user problem. According to the write-spec skill in Anthropic's product-management plugin (anthropics/knowledge-work-plugins), the Problem Statement of a product requirements document (PRD) also says who experiences the problem and how often. It states the cost of leaving the problem unsolved, in terms of user pain, business impact or competitive risk. The skill adds that the statement should be grounded in evidence: user research, support data, metrics or customer feedback.